Hye-jin is a paralegal supporting four litigators, and the office has dozens of open files. An attorney asks her to check something in "the construction one from last spring," and she cannot recall exactly how that file was titled.

If the office uses SuperLawyer, she can look it up inside Claude. SuperLawyer is a Korean law plugin in the Claude marketplace, made by Law&Company, and its MCP server lets a user list the cases in their workspace. The listing gives the reason for the feature: the user can pick the case to ask about.

So Hye-jin first brings up the list of workspace cases in the conversation, finds the construction dispute, and selects it. The server also supports analysis over that case's stored documents, such as records and briefs. Using it requires a SuperLawyer account.